A QA engineer launches two test scripts at the same moment, and both open MCP connections from the command line. Worried about ending up with two competing background processes, she started drafting a wrapper that records a process ID in a temp file.

The wrapper is unnecessary. The MCP Inspector v2 `mcpdo` command uses a background daemon, `mcpdod`, which already has a single-instance lock. The file is `mcpdod.lock`; it sits in the daemon directory (default `~/.mcp-inspector`) with mode `0600` and holds the daemon's pid. When two commands start the daemon at once, this `O_EXCL` lock lets exactly one win.

A live daemon is never taken over, while a lock left by a dead daemon is reclaimed. A clean stop removes the file. To see the running process by name, she can use:

```
pgrep mcpdod
```